**Worked example: annotating two pieces of data in MCP**

Suppose a server built on the Model Context Protocol (MCP), schema version 2026-07-28, exposes a project's build configuration and a page of background notes. The developer wants the client to know how the two differ. The `Annotations` type serves this purpose: it holds optional annotations that a client can use to inform how objects are used or displayed.

```ts
interface Annotations {
  audience?: Role[];
  priority?: number;
  lastModified?: string;
}
```

The build configuration is essential and is useful both to the person and to the assistant:

```json
{
  "audience": ["user", "assistant"],
  "priority": 1,
  "lastModified": "2025-01-12T15:00:58Z"
}
```

`audience` is an array of `Role` values saying who the data is intended for, and it lists two entries because content may serve several audiences. `priority` expresses how important the data is for operating the server. The value 1 means "most important" and marks the data as effectively required. `lastModified` gives the moment the resource last changed and should be an ISO 8601 string. The last activity timestamp in an open file, or the time when the resource was attached, are examples of what it can hold.

The background notes are meant for the person only and can be skipped:

```json
{
  "audience": ["user"],
  "priority": 0
}
```

A priority of 0 means "least important" and marks the data as entirely optional. This object omits `lastModified` and remains valid, since each of the three fields is optional.